Is the project opt-in always required to use the Cyber Verification Program on Claude Models on Google Cloud (Google managed)? Normally the program works there with the beta Enterprise Frontier Safeguards (EFS) after the project opts in to EFS. The exception is an organization that Anthropic has authorized to use Claude Mythos or Claude Fable models under Legacy ZDR, provided the authorization covers the program. That authorization is a data retention exemption, and with it no opt-in is needed.